**Q: Our Agent Battle session just ended. Where do I get the official results, and how can I check the winners' scores before giving out prizes?**

After an Agent Battle event, the Minecraft workshop on Claude Managed Agents from Anthropic's `cwc-workshops` repository, click **Download backup** in `/admin`, the host's web panel on the event server. The JSON file it produces is the final standings.

For prizes, the runbook describes a top-3 verification using `harness/verify.py`, which involves replaying the winners' run logs against their claimed scores. Afterward you can reset the board or simply leave it as it is, since the next event's reset clears it.